**`user-profiles-billing-2026-10-01`: required with `billing_policy`**

`user-profiles-billing-2026-10-01` is the beta header that belongs to Linked billing, the Claude API beta for charging requests to a customer's Claude organization. Its requirement is tied to one thing: the presence of `billing_policy`. Any Claude API request sending `billing_policy` has to carry this header as well. A request that leaves `billing_policy` out has no need of it, even when the same product makes that request.